"Streaming messages" and "Fine-grained tool streaming", two Claude API guides, each contain notes on strict tool inputs, meaning the inputs of tools marked `strict: true`. Those notes describe only models later than Claude 5.5. They do not describe Claude Mythos Preview or any model with a version number of 5.5 or lower, such as Claude Haiku 5.5.